A denials specialist named Hal keeps seeing claims rejected because an insurer bundles two services together or wants a different code than the one submitted. He hopes an automated coder could catch these problems straight from the chart.

The `procedure-coding` skill in the Claude for Healthcare plugin does not take on that job. Its README lists four exclusions: modifiers, NCCI bundling edits, MUE units and payer-specific code substitutions. The stated reason is that these "depend on payer rules not present in the clinical documentation." The skill works from encounter documentation, which records the visit and lacks those payer rules.

Hal can evaluate the skill for assigning CPT and HCPCS Level II codes, but the modifier, bundling, unit and substitution checks must happen outside it, using the payer's rules. The plugin is experimental and should not drive coverage decisions without qualified human review.